A graduate student studying coding agents wants to know how evenly an agent spreads its tests across an app. Anthropic's Long-Horizon Coding Agent Demo, the archived re:Invent 2025 repository anthropics/riv2025-long-horizon-coding-agent-demo, records one data point. Its ONBOARDING.md lists the harness's model as `us.anthropic.claude-opus-4-6-v1` via Amazon Bedrock.

The most recent successful run in the guide, issue #22, had 54/54 tests passing:

- 3 shared
- 7 infrastructure
- 6 backend
- 38 frontend

The guide's author judged frontend the most thoroughly tested area and called shared and infrastructure under-tested. The author also observed, "The agent tends to write more frontend tests when given freedom."

The student can cite the counts as the result of that single run and the tendency as the author's observation about this demo's agent. The agent wrote these tests itself as part of building the Canopy app.